**How do I keep key details alive when a long Claude conversation gets summarized?**

*My agent runs for hours. I like compaction because I don't have to manage context myself, but some decisions absolutely have to outlast the summary.*

Add the memory tool next to compaction. Compaction is the server-side feature that automatically summarizes the conversation as it approaches the context window limit, and it keeps the active context small without any client-side bookkeeping. The memory tool lets Claude write files under `/memories`, which your application stores and Claude can read back later. Those files preserve the information that must survive summarization. For long-running agents, using both is worth considering, since each covers a separate need: compaction handles context size, and memory handles what has to be kept.